**Q: Our Claude for Government organization was deactivated, and Anthropic has now reactivated it. I expected our reporting scripts to pick up again with their old admin API keys, but they don't. What's wrong?**

The old keys are revoked. Deactivating an organization revokes all of its admin API keys, and reactivation doesn't restore them. A request made with a revoked key returns a 401 error.

Create new keys after Anthropic reactivates the organization. In the organization admin portal, go to **Settings > Admin API keys**, select what each key can read, create it, and copy it right away, since the full key is shown only once. Then update each script with its new key.